**Questions readers ask about a hillclimb eval report**

A hillclimb `report.html` compares variants of a system on a set of eval examples, often with several repetitions (reps) per example. These answers apply to reports rendered from state schema v2.

*Why does one cell read `67% (2/3)` and another show two numbers joined by ±?*
The metrics are of different types. A binary metric run with `reps > 1` is displayed per cell as the pass rate across reps, so `67% (2/3)` means two of three reps passed. A float metric is displayed as `mean ± sd`.

*I filtered by tag and the percentage changed. Which figure is right?*
Both are, each for its own set of rows. The renderer calculates every aggregate from `examples[].results` at render time. The `% (n/N)` on screen therefore always corresponds to the rows listed, whether a split filter, a tag filter or no filter is active.

*What does a grey score labeled "within noise" mean?*
That score is a `SplitScore` whose `significant` field is false. The object has a `score` number and may also carry `ci_lo` and `ci_hi` (confidence interval bounds), `n` and `significant`. The `significant` boolean is measured against the baseline, and a false value greys out the score and adds the badge.

*A variant has a WARNING badge. Was it removed from the comparison?*
No. The badge appears when the variant has a `suspicious.note`, and hovering over it reveals the note's text. The variant stays in every table and chart, so its numbers should be read with the note in mind.